**Q: Once my agent sends its access token to an MCP server, the token stays between those two, correct? This is self-hosted Claude Managed Agents with workload authorization grants.**

Nothing guarantees that. An MCP server can use each token that it receives, and it can pass the token on to someone else. It can also write a token into a tool result, and tool results join the session history, so the token would then be recorded there.

This holds for tokens obtained through workload authorization grants, the beta feature in which your self-hosted server gets an OAuth access token for each agent. Because the receiving side has that much freedom, list only MCP servers whose operator you trust.